**What Claude Code's helper script checks leave out**

Claude Code's checks on Enterprise Admin Console helper scripts (the **Helper script** and the **OTLP headers helper script**) have two gaps. They don't cover the programs that the script starts, and they don't cover code that the script's interpreter loads from the developer's folders. What Claude Code in the terminal does check is, on macOS and Linux, the script, its `#!` interpreter, files named by arguments and the folders above them, and on Windows, the location of the script and of files named by arguments.